**Do I rename my `group_type` filter for rate limits?**

*I heard `group_type` was replaced in Anthropic's Admin API on version `2026-10-21`, so I'm about to change my rate limit query to use `group.type`. Right?*

Leave the query as it is. The `group_type` query parameter still has the same name, so the Python SDK accessor keeps this shape:

```python
client.beta.organization.rate_limits.list(model=..., group_type=...)
```

What changed on `2026-10-21` is the response. It no longer has a `group_type` field, and you read `group.type` in its place. This covers listing organization rate limits, listing workspace rate limits, and the response you get when setting a workspace's limits. Nothing errors when the old field is absent, so fix the code that parses results.